**Converse and GovCloud users can't resume Claude turns with a token**

Code that reaches Claude through Converse on Amazon Bedrock `bedrock-runtime` has no access to token-based turn resumption, because only InvokeModel offers it there. AWS GovCloud is excluded on Amazon Bedrock too, including on `bedrock-runtime`. Outside those limits, Amazon Bedrock has the capability in beta. So do the Claude API, Claude Platform on AWS, Microsoft Foundry and both variants of Claude Models on Google Cloud (Anthropic managed and Google managed). The feature with this availability is Resumable Messages.